**I figured Claude could only handle a few pictures at a time. Is checking a whole folder of exported graphics for branding mistakes out of reach?**

It's within reach. In Claude Cowork, Claude Opus 5.5 can read a large folder of image exports at high resolution. It can spot off-brand colors, outdated logos, and missing legal copy across those files.

Cowork is where you hand Claude a task and come back later to review the results. For this job, you point Claude at the assets folder and at your brand guidelines. What comes back is a categorized list of violations, and each one has a confidence rating.